**Briefing for plant supervisors: reading and keeping the Claude for Manufacturing floor view**

**What appears in the report.** The daily-production-report skill in Anthropic's Claude for Manufacturing plugin can redraw your floor as a schematic and put each machine's numbers at that machine's position, on the reasoning that a bottleneck is found faster on a map than in a table. Nothing on the schematic is newly calculated. Each number is a row of the figures block that the report computed beforehand.

**What to keep in mind.** The picture reflects the last export and states this, so it is not a live display. Positions are approximate because the drawing is not to scale. The OEE (overall equipment effectiveness) table remains underneath and still holds the three components for every asset.

**Where the layout is stored.** After you approve the matches between drawing labels and assets, the skill writes a section headed `### Floor layout - <site>` into the plant profile at `profile_path`. It replaces that section alone and increments `Layout version`. Each row has a `mapping_status`, which is `confirmed` only where you confirmed the match and `proposed` or `unmapped` otherwise. You are not asked to approve a second time, because the yes given during setup covers the save.

**How to know that it was kept.** The skill instructs Claude to use the word "saved", along with the page's name, only once the `saved` check has confirmed it. From then on the layout travels with the plant setup page, and any new task retrieves it without an attached file by running:

```
plant_setup.py find
```

If the artifact tools are unavailable or the page is refused, Claude is to tell you that the layout is only in the current task's `profile_path` and lasts only for that task.